Getting a Zoom app through Marketplace review is the topic of "Marketplace Publishing", and deploying, governing, and operating integrations at enterprise scale is that of "Enterprise App Deployment". Local testing patterns, mocks, and safe development loops sit in "Testing and Development"; a smaller bundle/runtime footprint in "SDK Size Optimization"; wrapper patterns and GUI frameworks in "SDK Wrappers and GUI"; high-definition requirements in "HD Video Resolution". Quality statistics and performance indicators belong to "QSS Monitoring", while usage metrics and reporting data belong to "Minutes Calculation" and "Usage Reporting and Analytics". The `zoom-general` skill of the Zoom plugin in anthropics/knowledge-work-plugins indexes them all.